**Q: I'm new to the Anthropic Terraform provider. When I read `anthropic_rate_limits`, what does each thing in the result actually contain?**

The data source returns a list named `items`, and every element is one rate-limit entry with four read-only attributes. The `id` string is the identifier of the entry itself. The `group` attribute describes the rate-limit group that the entry's limits apply to. The `limits` list holds the limiter values that apply to that group. Finally, `models` is a list of strings naming the models that the limits apply to; it is `null` for groups that are not model groups.

```hcl
data "anthropic_rate_limits" "all" {}

output "limits_by_entry" {
  value = { for item in data.anthropic_rate_limits.all.items : item.id => item.limits }
}
```